**Troubleshooting: Claude API features that do not behave as expected**

*Compaction does not seem to take effect.* Check three things. The model must be one that supports compaction, because support is limited. The request needs the beta headers that compaction uses. The trigger config should match the conditions under which you expect it to run.

*Prompt cache behavior changed after enabling context editing.* The two are linked: context editing clears content from the context, and it has an effect on the prompt cache. Review the thresholds that drive clearing, along with the minimum-to-clear setting.

*A message thread that worked earlier can no longer be used.* Threads have a limited lifetime, so age is one cause to rule out. Inspect how the request sets the `thread` field too. If the handling is hand-written, consider the SDK helper for your language.

*A feature fails only when threads are in use.* Not every feature is supported together with message threads. See whether the failing one is among the unsupported features.

*Output does not match the expected schema.* Confirm that the request actually uses structured outputs. The setting is `output_config.format`, and that feature is the one that enforces a schema. Grammar compilation and caching are part of how it works.

*Computer use code does not match current examples.* Look at the version identifier. An integration on `computer_20251124` uses the earlier tool version, and documented migration steps lead from there to `computer_toolset_20260801`.